**I already send the compaction beta header. Is that enough to use `prefix_mismatch_behavior`?**

One more header is needed. `thinking.block_binding.prefix_mismatch_behavior` controls what the Claude API does when a returned thinking block fails the prefix check against the conversation that produced it, and it requires `thinking-binding-controls-2026-08-01`. With compaction, send that alongside `compact-2026-09-04`. In the Python SDK:

```python
import anthropic

client = anthropic.Anthropic()
response = client.beta.messages.create(
    model="claude-fable-5-1",
    max_tokens=8192,
    betas=["compact-2026-09-04", "thinking-binding-controls-2026-08-01"],
    thinking={
        "type": "adaptive",
        "block_binding": {"prefix_mismatch_behavior": "error"},
    },
    messages=history,
)
```

Here `history` is your list of messages. With `"error"`, a thinking block that fails the check on Claude Fable 5.1 turns the request into a 400, which suits tests of turns kept after compaction.